**Deciding whether to resubscribe after termination**

When an MCP event subscription ends with a `terminated` signal, the error code inside it determines the client's next move. Stopping is the response to `Forbidden`, while rediscovering and resubscribing is the response to either `NotFound` or `Unsupported`. These three belong to a set of five general-purpose codes requested by SEP-3415, the Model Context Protocol Events extension proposal created on 2026-10-05. Whether to allocate them as new codes or express them as `InvalidParams` carrying typed `data` remained an open question in that proposal.